A workspace's Data retention page in the Claude Console takes all four steps that enable Enterprise Frontier Safeguards (EFS, beta) on Claude Platform on AWS:

1. Select the **Enterprise Frontier Safeguards** card.
2. Select your bucket under both **Sealed Safety Data storage** and **Safety Case and Transcript storage**.
3. Attach a customer-managed key (your own encryption key) if you want one.
4. Save.

Stay on the page throughout, and save only at step 4.